Vani by Zoho, a plugin for Claude, lists nine tools concerned with Spaces, teams, members and sharing, where a Space is a workspace in Vani. Four name Spaces: `createSpace`, `createSpaceMembers`, `createSpaceRequest` and `acceptSpaceRequest`. Three name teams: `createTeamMember`, `createTeamRequest` and `acceptTeamRequest`. The remaining two are `createEditionMember` and `createExternalShare`. Both Spaces and teams have a create tool and an accept tool for requests.